**Q: Claude Code's `/status` shows "not offered here" in the Auto mode server row for one developer and "not offered for this model" for another. Same thing?**

No, they call for different fixes. The **Auto mode server** row reports on auto mode's server-side checks.

- `not offered here` means those checks aren't available to that session. The step to take is to contact support.
- `not offered for this model` means the session is running on an older Amazon Bedrock model. Move that developer to a model or inference profile that auto mode supports.

After switching the model or inference profile, restart Claude Code and read the row again.